**What object comes back after an environment is deleted?**

I'm defining a struct for the result of the Claude API's environment delete call. What's the response type called, and which fields should I model?

**Answer:** The beta Delete Environment endpoint (`DELETE /v1/environments/{environment_id}`) returns an object named `BetaEnvironmentDeleteResponse`. It has three fields:

- `type` states the kind of response. Its value is always `"environment_deleted"`, and that string is also the default.
- `environment_id` is a string holding the environment identifier.
- `id` is a string that also holds the environment identifier, but it is deprecated.

For your struct, treat `type` as a fixed literal and take the identifier from `environment_id`. The deprecated `id` always carries the same value as `environment_id`, so it adds no extra information.